**I'm nervous about side effects. If I test our marketplace content through the API, does it get hooked up or saved somewhere?**

No. The two validation endpoints in the Claude Enterprise Plugins API connect nothing, store nothing, and record nothing on the Activity Feed. They only report what a synchronization would do.

`POST /v1/organizations/plugin_marketplaces/validate_repository` reads a public GitHub repository. `POST /v1/organizations/plugin_marketplaces/validate_archive` reads a `.zip` of the marketplace directory that you upload, which is the route for a private repository or one on another host.

Either way you receive the same report. It tells you whether `marketplace.json` is well-formed, which plugins would be skipped and for what reason, and which plugins have warnings.